**`GET /v1/organizations/connectors` gives me a 404. Wrong path?**

The path is right, so check your headers first. The List Connectors endpoint of the Claude Connectors API is in beta, and each request has to carry `anthropic-beta: ce-connectors-2026-09-16`. Leave that header off and the server answers `404`, exactly the response you would get if no such endpoint existed, which makes the mistake look like a typo in the URL.

```bash
curl https://api.anthropic.com/v1/organizations/connectors \
    -H 'anthropic-version: 2026-10-21' \
    -H 'anthropic-beta: ce-connectors-2026-09-16' \
    -H "Authorization: Bearer $ANTHROPIC_API_KEY"
```

Also confirm that your organization can use the API: it is for Claude Enterprise only, and excludes Claude Platform (Claude Console) organizations and those with HIPAA readiness enabled.